Arca Life Sciences, the free Claude marketplace plugin titled Arca FDA, Trials & PubMed, names its intended fields in its listing. It is meant for life sciences, pharma, biotech and drug development. It is likewise meant for regulatory affairs, regulatory intelligence, medical affairs, quality assurance and medical research. The plugin searches public regulatory, clinical and scientific records with citations to original sources.